A digital transformation manager at an insurance company wants to show that autonomous AI can lighten workloads, but her board is nervous about errors. She needs a first project that matters and that cannot do much damage.

In "Building AI agents for financial services" (October 30, 2025), Anthropic recommends high-impact, low-risk targets, areas where the stakes are manageable but the potential impact is meaningful. The article suggests looking for processes where human oversight already exists or where the consequences of imperfect automation remain minimal, since these suit early adoption without introducing excessive organizational risk. It names three natural entry points: customer service triage, internal knowledge retrieval and routine data validation. In each, the article says, AI agents can immediately reduce workloads while humans remain in the verification loop, still checking the results.